A revenue operations analyst asks who has been active at her target accounts and gets an empty result, although she knows people there have been engaging. The cause may be a filter aimed at the wrong kind of list.

According to the Common Room plugin's watchlist skill, a segment in `Me.segments` holds either contacts or organizations, and the filter must match. Account queries are scoped with `groupSegmentId`. To find contacts at those accounts, Claude nests an Organization group (`target` "Organization") carrying `groupSegmentId` inside the Contact filter.

`memberSegmentId` only matches a segment that holds contacts, such as a champion list, so it will not work on her list of organizations. If a `memberSegmentId` query comes back empty, the skill tells Claude to check the segment's `entityCount` before reporting no changes.